Hannah's Model Context Protocol (MCP) server exposes a museum's catalog notes. To hint at who a note is for, how much it matters and how fresh it is, she has been pasting tags like "[important, updated Tuesday]" at the top of the text.

The MCP 2026-07-28 schema has a structured place for such hints. The `Annotations` type carries optional annotations for the client, which can use them to inform how objects are used or displayed.

```ts
interface Annotations {
  audience?: Role[];
  priority?: number;
  lastModified?: string;
}
```

`audience` names who the data is intended for, `priority` says how important the data is for operating the server, and `lastModified` records when the resource last changed. All three fields are optional, so Hannah can set just the ones that she has values for and drop the text tags.